Deciding which apps to register together is also deciding which apps get cut off together. A revocation in the Claude Console can't be reversed, and it reaches every bundle ID in the registration at once. The form accepts one Apple Developer Team ID entry and as many as 32 bundle IDs. This shared unit is the app integration, which lets Swift apps authenticate to Claude with Apple's App Attest service through the beta Claude for Foundation Models package.